**I'm new to these Claude Desktop SSH links. To point one at a project directory, can I write a relative path like `srv/payments`, and is it a folder on my computer or the server?**

The folder is on the remote machine, and a bare relative path doesn't fit the format. You name the folder with the optional `ssh_folder` parameter, whose value must start with `/` or `~/`, or be just `~`. Write `/srv/payments` with its leading slash:

```text
claude://code/new?ssh_host=build.example.com&ssh_folder=/srv/payments
```

A value such as `~/project` is also in an accepted form. People who open the link should check the host and folder before they confirm the connection. SSH links of this kind require Claude Desktop v2.110.0 or later.